`skills/kubernetes-ops/SKILL.md` is an example skill file inside enterprise-devops, the sample plugin described by the advanced plugin example in the plugin-structure skill of the plugin-dev plugin (GitHub repository anthropics/claude-plugins-official). Its frontmatter names the skill Kubernetes Operations, sets its version to 2.0.0 and lists the situations that call for it.

```markdown
---
name: Kubernetes Operations
description: This skill should be used when deploying to Kubernetes, managing K8s resources, troubleshooting cluster issues, configuring ingress/services, scaling deployments, or working with Kubernetes manifests. Provides comprehensive Kubernetes operational knowledge and best practices.
version: 2.0.0
---
```